**We grade with a pairwise judge. Do latency and token counts still get logged, and where do they go?** Building an eval for our Claude app.

Yes. Whatever grades quality, whether a programmatic check, a pairwise judge, a pointwise rubric or a human, record the side-channel metrics you picked on every case. Side-channel metrics are the measurements beside quality, such as seconds per turn, cost per call and output tokens.

Give each one its own column alongside the quality score, and don't fold them into it. A case's row then shows the quality grade as one value, with its seconds per turn, cost per call and output tokens as separate values next to it.